**What clears a turn-scoped system message, and what does not**

A turn-scoped system message (`role: "system"`, `clear_at: "next_user_message"`) in the Claude Messages API renders until a `role: "user"` message appears after it, including one made only of `tool_result` blocks. Assistant turns have no effect on it. Two cases follow: when an assistant turn paused with `pause_turn` continues, and when a server-side tool loop runs, no user message is added, so the model still receives the text. The feature is in beta behind the header `mid-conversation-system-clear-at-2026-08-21`.